The app's own `state` and code challenge are required when an app waiting on Sign in with Claude (beta) goes through your login page. The app sends both, checks `state` when the redirect returns, and redeems the page's single-use code with its verifier, the value behind the challenge. The rules for sign-ins that the app runs itself hold on this route too: never accept a pasted callback URL or code, and don't start a sign-in where the callback can't reach the starting device.